# Security review notes: an invoicing tool's Linked billing app

An engineer reviewed the OAuth app that an invoicing tool registered in the Claude Console for Linked billing, the Claude API beta in which customers pay for a product's Claude usage through their own Claude organization. Four items were examined.

**Item 1: the client ID is visible in a browser URL. No change needed.** The `clid_` value appeared in the redirect that sends customers to the approval page. That is expected. The client ID is public, and all requests to Anthropic's authorization server, `auth.claude.com`, carry it.

**Item 2: the source of the back end's identity. Accepted.** The back end proves who it is through Workload Identity Federation, using short-lived tokens from the team's own identity provider. Had that provider been missing from the listed ones, the team could have registered it as a federation issuer, which works for any OpenID Connect provider.

**Item 3: the subject pattern is too broad. Fix.** The **Subject pattern** matched the `sub` claim of several unrelated workloads. `auth.claude.com` accepts any token from the identity provider that fits the match settings, so each of those workloads could present itself as the app. The reviewer asked for the tightest pattern that the billing back end permits, and noted that claim conditions under **Advanced match options** are the alternative way to define a match.

**Item 4: client assertion lifetime. Fix.** A client assertion is the JWT that the back end sends to prove that a request comes from the app. The team issued assertions at the issuer's maximum lifetime, which defaults to 1 hour. Someone who intercepts an assertion can use it up to the moment it expires, so the reviewer asked for a shorter lifetime inside that limit.